`facebook-ads` and `google-ads` are two skills in the Windsor.ai for CRM & Pipeline plugin for Claude, and both work through Windsor.ai. The `facebook-ads` skill analyzes and manages Meta Ads, meaning Facebook and Instagram ad placements. The `google-ads` skill analyzes and manages Google Ads, including pulling campaign, ad group or keyword metrics.